`POST /v1/organizations/ip_allowlist` in the Claude Admin API (beta) saves all of a request's changes or none of them. Each range in the request has to be written in the allowlist's entry format. The response holds the new list, sorted as text, along with its new `ip_ranges_version`. Text sorting places an IPv6 range among the IPv4 ones:

```json
"ip_ranges": ["198.51.100.0/24", "2001:db8::/48", "203.0.113.0/24"]
```